**Q: How does Anthropic's Claude Code Migration Kit suggest picking a model size for each role?**

The kit's CLAUDE.md says that token spend concentrates in loops and that "blast radius decides the tier, not task prestige." It assigns tiers by role:

- Rulebook authorship and amendments get the largest available model, because this is one-time work and every error replicates into every translated file.
- Skeptic reviewers get the largest or mid tier, depending on gap complexity.
- High-volume translation implementers get the mid or small tier, since two reviewers and a compiler stand behind them.
- Fixers get the mid tier, because the compiler is the real referee.